A café owner's bookkeeping draws on three things he did not make himself: a cash-flow template downloaded from a website, a price list sent by a supplier, and sales figures imported from another system. He thinks of them as plain numbers and plans to let Claude combine them in Excel.

All three are kinds of external file that carry a risk with Claude for Excel, the Excel add-in. Downloaded templates, vendor files and data imports can contain prompt injections, which are hidden instructions that try to trick Claude into taking unintended actions.

He should use Claude for Excel only with spreadsheets that he trusts, so each of the three files needs that judgment first. If he goes ahead and Claude proposes a risky operation, he is asked to confirm before it runs, and he should review that request carefully.